At a print shop, customers upload a poster and discuss corrections with a proofing assistant on Claude Fable 5.1. The backend re-encodes the poster each time it builds a request. The picture looks identical, yet the model's earlier reasoning does not survive.

Re-encoding can produce different bytes, just as re-fetching a URL can. Claude Fable 5.1 has preserved thinking, so the Claude API compares each `thinking` block's record of the earlier conversation with what is sent now, and a poster whose bytes have drifted can break the match.

The Files API solves this problem. The conversation refers to the poster by its `file_id`, so the content stays the same from turn to turn. The reference does not lower the tokens that the image costs and does not act as a cap. To make the poster cheaper, the shop downscales it at ingestion, before the first request that carries it.